`title`, the page-supplied name of a tab in a `browser_state` report, should be sent to the Claude API without escaping. For the browser use tool (`browser_toolset_20260801`), the API escapes double quotes and backslashes in titles while rendering, so a title you escaped first reaches Claude double-escaped. A download entry's `url`, `path`, and `error` are quoted and escaped in the same manner. These values stay untrusted text that Claude reads, and truncating or dropping a suspicious title remains worthwhile.